**How to keep an immersive Zoom layout the same for every participant**

Immersive mode in the Zoom Apps SDK Layers API replaces the standard gallery view with a custom layout in which an app positions each participant's video. The Zoom plugin in the anthropics/knowledge-work-plugins repository (under `partner-built/zoom-plugin`) includes an immersive-mode example that handles multi-participant sync. In that design the host controls the layout, and Socket.io broadcasts each change to all participants through the app's own backend.

**Step 1: the host sends the layout.** The host emits a `layout-change` event. Each entry holds a participant's `uuid`, a position (`x`, `y`) and a size (`w`, `h`).

```javascript
socket.emit('layout-change', {
  participants: [
    { uuid: 'a', x: 40, y: 100, w: 580, h: 500 },
    { uuid: 'b', x: 660, y: 100, w: 580, h: 500 }
  ]
});
```

**Step 2: every participant applies it.** The listener loops over `layout.participants` and draws each entry, mapping `w` to `width` and `h` to `height`.

```javascript
socket.on('layout-change', async (layout) => {
  for (const p of layout.participants) {
    await zoomSdk.drawParticipant({
      participantUUID: p.uuid,
      x: p.x, y: p.y, width: p.w, height: p.h, zIndex: 1
    });
  }
});
```

**Step 3: account for Retina/HiDPI displays.** For those screens, the plugin's example says to multiply coordinates by `window.devicePixelRatio`. It reads the ratio with `const dpr = window.devicePixelRatio || 1;` and passes `x`, `y`, `width` and `height` each times `dpr` to `zoomSdk.drawParticipant`, as in `width: 640 * dpr, height: 480 * dpr`. The `zIndex` value, which sets stacking order, stays unscaled. The sync listener above passes the broadcast values straight through without this multiplication, since the example shows the two techniques as separate snippets.